Rocket, a platform that uses Claude to generate websites from a natural language prompt, had passed one million users by the time of Anthropic's case study, which reports that more than a million people had built websites on it. The study also describes users who had previously spent 10 or more hours iterating with other AI tools to reach a passable result. On Rocket, those users found they could reach that point with a single prompt.